A developer who wants to add generated video, images or audio to an app can do so through Runway's API, with models from Runway and from other providers. The Claude marketplace plugin that helps with this integration is called Runway Dev. It does not produce the media itself: generation runs through the Runway API inside the application being built, and project resources are reachable only with a Runway Dev account.